**Continuing an imported conversation**

An imported conversation in Claude Desktop on third-party (3P) is a copy of earlier history, such as a claude.ai chat, that can be picked up again. Open it from the sidebar and keep chatting. The reply comes from the configured inference provider, not from claude.ai. For some imported sessions, Claude Desktop asks for confirmation the first time a message is sent.